A webcomic artist's site lives in a Git repository, and an agent on the Claude API both hunts for broken image links and publishes new strips. Hoping to speed things up, the developer considers running all of the agent's shell commands simultaneously.

That is unsafe when everything passes through bash. The harness, meaning the code that handles Claude's tool calls, gets only an opaque command string with the same shape for every action. From that string it can't tell a parallel-safe `grep` from a parallel-unsafe `git push`, so it must serialize, running bash actions one after another. The speedup has to come from a change in the tool surface. Link hunting moves to dedicated read-only tools like `glob` and `grep`, which can be marked parallel-safe, while the publishing commands that stay in bash keep running in sequence.